About an hour is the window within which a new or cleared workspace rate-limit override takes effect on the Claude API. Someone who has just lowered a workspace's `requests_per_minute` value, or cleared it with `null`, should allow for that period instead of expecting an instant switch. The timing applies to changes made through Set Workspace Rate Limits, `POST /v1/organizations/workspaces/{workspace_id}/rate_limits/{rate_limit_id}`.